A news-digest service wants to look into its prompt cache behavior on live traffic, but the team has a house rule against shipping code that depends on beta headers. The investigation has been on hold for that reason.

The obstacle went away on September 23, 2026, when cache diagnostics left beta on the Claude API. The `cache-diagnosis-2026-04-07` header stopped being required, and requests that still sent it went on working as before. Opting in takes only the `diagnostics` object on the Messages request, shown here as it looks on a first turn:

```json
"diagnostics": {"previous_message_id": null}
```

One side effect reached all traffic. From that date, every response from `POST /v1/messages` included a `diagnostics` field, and its value is `null` when the request had no `diagnostics` object. The digest service's other calls therefore show the field too, with `null` as its value.